**Our Keycloak address redirects, and the clocks drift about a minute. Blockers?**

*We want it to accept the workload authorization grants from a self-hosted Claude Managed Agents deployment.*

Both are, so sort them out before configuring the realm. Keycloak has to be at an `https` URL with no redirect. Its clock and the clocks on the deployment's servers must differ by less than 30 seconds, and a minute is outside that. Clock drift can surface during testing: a call that should work gets an `answer` of `invalid_client` or `invalid_grant` in the session's deployment log.

You also need four inputs in hand: the deployment's issuer URL, its key set file, the MCP server's exact URL and the names of that server's scopes.